# Design note: proxy and failure handling for a shopping assistant

The assistant is an iOS 27 (beta) Swift app using Claude for Foundation Models, the beta package that drives Claude through Apple's `LanguageModelSession`.

**Request path.** The team already runs a back end, so the app uses `.proxied` and carries no Claude key:

```swift
let model = ClaudeLanguageModel(
  name: .sonnet5,
  auth: .proxied(headers: ["X-App-Token": "..."]),
  baseURL: URL(string: "https://api.example.com/claude")!
)
```

The relay checks `X-App-Token`, which accompanies every request, to authorize the caller. A relay with no such check would be given `[:]`. Incoming traffic consists of standard Messages API requests. The relay sets `Authorization: Bearer <credential>`, using a Workload Identity Federation access token or a Developer API key, and passes each request on to `https://api.anthropic.com`.

**Busy periods.** HTTP 429 and HTTP 529 both reach the app as `LanguageModelError.rateLimited`. The design answers that single turn with `SystemLanguageModel`, Apple's on-device model. Queuing the request and showing a retry button are the other common options. A request that outlasts the configured timeout arrives as `.timeout`.

**Catch order.** The handler has three clauses. It starts with `catch ClaudeError.missingCredential` for authentication failures. Next comes `catch let error as LanguageModelError`, covering rate limits, timeouts, guardrails, `.contextSizeExceeded` and decoding. A general `catch` closes the chain and takes other `ClaudeError` cases, transport errors and unmapped API errors. Those unmapped errors, such as a permission error or an invalid request, use a type that the package keeps non-public, so the app logs `localizedDescription` to get the API's message.